**Q: I expected every document source in `anthropic_beta_deployments` to keep its value in an attribute called `data`. Is that how the file, text and URL ones work?**

Of those three, only the text one does. In the Anthropic Terraform provider's `anthropic_beta_deployments` data source, each of these variants under `items.initial_events.user_message.content.document.source` has a single read-only string with its own name:

- `file.file_id` is the ID of a previously uploaded file.
- `text.data` is the plain text content.
- `url.url` is the URL of the document to fetch.

So a file source gives you `file_id`, and a URL source repeats the word as `url.url`. The fourth variant, `base64`, also has a `data` attribute, but there it holds Base64-encoded document data.